**Worked example: one question through a basic RAG pipeline with `claude-haiku-5-5`**

This trace uses the Python code of the Claude Cookbook's retrieval augmented generation (RAG) guide, published July 2, 2024. The question is "How can you create multiple test cases for an evaluation in the Anthropic Evaluation tool?"

*Before the question arrives.* The guide's vector database class, `VectorDB`, has embedded every documentation chunk. What it embedded was heading plus body, `f"Heading: {item['chunk_heading']}\n\n Chunk Text:{item['text']}"`, while the untouched chunk records were stored as metadata.

*Search.* `VectorDB.search` embeds the question with `voyage-2` and scores the chunks with `np.dot(self.embeddings, query_embedding)`. After sorting from best to worst, it returns at most `k` chunks whose similarity reaches `similarity_threshold`. The defaults are `k=5` and `0.75`, and an empty database raises `ValueError`. The helper `retrieve_base` runs this search with `k=3` and joins the chunk texts into `context`.

*Prompt and call.* The question goes in `<query>` tags and the context in `<documents>` tags. Two instructions close the prompt, one on faithfulness to the context and one against preamble.

```python
def get_text(response):
    return "".join(block.text for block in response.content if block.type == "text")

def answer_query_base(query, db):
    documents, context = retrieve_base(query, db)
    prompt = f"""
You have been tasked with helping us to answer the following query:
<query>
{query}
</query>
You have access to the following documents which are meant to provide context as you answer the query:
<documents>
{context}
</documents>
Please remain faithful to the underlying context, and only deviate from it if you are 100% sure that you know the answer already.
Answer the question now, and avoid providing preamble such as 'Here is the answer', etc
"""
    response = client.messages.create(
        model="claude-haiku-5-5",
        max_tokens=2500,
        messages=[{"role": "user", "content": prompt}],
    )
    return get_text(response)
```

*Result.* The function returns one string, made from the text blocks of the reply from `claude-haiku-5-5`, with output limited to 2500 tokens.